Omar's warehouse assistant wraps each Claude call in a function that hands back just the reply's wording. Now that Claude can ask his server to run functions, the calling code has no way to see those requests, because they were discarded inside the wrapper.

For tool-enabled conversations with Claude on Google Cloud's Vertex AI, a Python `chat` helper should return the full message from `client.messages.create` instead of only its text:

```python
    message = client.messages.create(**params)
    return message
```

Here `client` is the Anthropic Python SDK client and `params` is the dictionary of request parameters. Claude's responses can contain both text blocks and tool use blocks, the blocks that request a tool. Returning the complete message preserves all the information Claude provides, so Omar's loop can store the response in the history and run any requested tools. Text gets extracted separately when a person needs to read it.